# Decision guide: session, shell, or GitHub Actions for a Claude Security scan

The Claude Security plugin for Claude Code scans code for vulnerabilities in three places: a Claude Code session, the `claude-security` shell command, and a GitHub Actions job. Four questions narrow the choice.

**Which operating system do you use?** The shell command's sandbox is Linux-only. The command isn't supported on macOS or WSL 2, so use a session there. On Windows it stops unless you add `--no-sandbox`, which takes the place of `--provider` and `--model-base-url`:

```bash
claude-security --no-sandbox --changes
```

That scan runs in Claude Code's auto mode with your user's access.

**How do you sign in on Linux?** The sandbox supports your Claude Code login, your active `gcloud` account, and a provider's access key, API key, or token from environment variables. Other cloud provider sign-ins, such as an AWS profile, AWS SSO, `az login`, or Application Default Credentials, call for a session.

**Do you want pull requests scanned in CI?** The GitHub Actions job needs a GitHub-hosted Linux runner on GitHub.com, plus Anthropic API access or a third-party provider. A paid plan can't sign the job in. The plugin's GitHub Actions guide, in the `anthropics/claude-plugins-official` repository, explains how to add the workflow and create a credential for this job alone. Use the job only where you trust everyone who can push.

**Is the repository public?** There, the job's review, its job summary, or its report artifact can disclose a live vulnerability. Scan in a session to keep findings private.

| Situation | Choice |
| :- | :- |
| macOS or WSL 2 | Session |
| Windows shell | `--no-sandbox` |
| Linux with AWS SSO | Session |
| Public repository, private findings | Session |